**Files you added yourself move with the merge**

Adding your own files to an imported duplicate project and then merging it into the same-name existing project doesn't strand those files, as long as Claude Desktop on third-party (3P) is at version 20.3155.0 or newer. The merge carries their folder over to the existing project. The rule covers files you supplied on the duplicate's page, not the ones delivered by the import, and the place on that page where such files are added is the **Files** row.